**Running an MCP server as a subprocess from TypeScript**

To have a client start a Model Context Protocol (MCP) server as its own subprocess, exchange messages with it over stdio, and settle on a protocol version, one call is enough in the TypeScript MCP SDK (2.0.0 or higher):

```typescript
await this.mcp.connect(this.transport);
```

Here `this.mcp` is the SDK's `Client`. The connection does not end after a request: the client from the "Build an MCP client" tutorial keeps it open until its `cleanup` method closes it. The object in `this.transport`, which carries the server's start command, is a `StdioClientTransport` imported from `@modelcontextprotocol/client/stdio`.